**Q: What's the right order of operations to reconnect to a Claude Managed Agents session without losing events? TypeScript SDK.**

Open the stream first, since it buffers server-side. Read the full history next, then tail the live stream and dedupe by ID.

```ts
const seenEventIds = new Set<string>()
const stream = await client.beta.sessions.events.stream(session.id)

for await (const event of client.beta.sessions.events.list(session.id)) {
  if (!event.processed_at) continue
  seenEventIds.add(event.id)
  handle(event)
}

for await (const event of stream) {
  if (!('id' in event)) continue
  if (!seenEventIds.has(event.id)) {
    seenEventIds.add(event.id)
    handle(event)
  }
  if (event.type === 'session.status_terminated') break
  if (event.type === 'session.status_idle' && event.stop_reason.type !== 'requires_action') break
}
```

Here `handle` is your own event handler. The `seenEventIds` set prevents double handling while the live stream catches up with what the history already returned.